Owen, a site reliability engineer, runs a daily job at whatever hour the scheduler picks. His draft asks for Claude token totals from "24 hours ago" until "now", so the window begins at 14:37 one day and 09:12 the next.

The Messages Usage API, in the Claude Usage & Cost Admin API, reports token consumption in time buckets, which are fixed intervals containing aggregated usage. A window that starts mid-afternoon doesn't line up with daily buckets. The Claude Cookbook's Python examples snap timestamps to the start of the UTC day, so that they align with bucket boundaries:

```python
from datetime import datetime, time, timedelta

today = datetime.combine(datetime.utcnow(), time.min)
params = {
    "starting_at": (today - timedelta(days=1)).strftime("%Y-%m-%dT%H:%M:%SZ"),
    "ending_at": today.strftime("%Y-%m-%dT%H:%M:%SZ"),
    "bucket_width": "1d",
    "limit": 1,
}
```

Owen's job now requests the previous UTC day from `usage_report/messages`, whatever time it runs.